**What unit are table widths in for the `docx` JavaScript library, and how wide can a table be on a normal Letter page?**

Widths are in DXA, which means twentieths of a point, and 1440 DXA equals 1 inch. A Letter-size page with 1-inch margins leaves a usable width of 9360 DXA, so that is the total to divide among the columns of a full-width table. These figures come from the docx skill tutorial (docx-js.md) in the resume-generator demo of anthropics/claude-agent-sdk-demos. The 9360 figure depends on both conditions, Letter size and 1-inch margins. In code, the `columnWidths` array on a `Table` holds DXA values, and a cell names the unit explicitly:

```javascript
width: { size: 4680, type: WidthType.DXA }
```